A "Next steps" strip that stays visible at all times, an overview with success criteria, and the workstream sequence make up the core of the status page. Background, plan, risks and FAQ tabs are added only when they earn their place. All of it sits in a single tabbed HTML file that is self-contained. This is the page format produced by project-artifact, Anthropic's status page plugin in the `claude-plugins-official` repository.